**Q: I'm new to Zoom Apps and trying to picture this. Say someone from outside joins our meeting and they've never installed my app, or they don't even use Zoom. What happens when they open it?**

They arrive in your Zoom App in an unauthenticated state. The Guest Mode example in the Zoom plugin from Anthropic's knowledge-work-plugins repository describes these participants as external guests, a group that covers non-Zoom users and users who haven't installed your app. Guest mode is the feature for handling them: it lets the app progressively request authorization. In the example, such a guest first sees a view with read-only or minimal content and an authorize button, and the app moves to full access once the participant has authorized it.